**So Atlassian uses Gemini Flash for the bulk agents and saves Claude for the hard stuff. Do I have that right?**

Yes. Anthropic's Atlassian case study reports that Atlassian moved the platform behind its high-volume custom agents to Google's Gemini Flash family, which is now the default for those general-purpose customer agents. Claude carries the complex, long-running work. Sherif Mansour, Atlassian's Head of AI, said the company significantly reduced operational costs for customers running continuous AI workflows. He described the result of using Gemini and Claude through Google Cloud as "a rare trifecta: costs dropped, quality improved, and latency remained optimized."